`token_lifetime_seconds` accepts values from 60 to 86,400 and defaults to 3,600. It belongs to the federation rule, the Workload Identity Federation resource that binds an identity provider to a service account, and it sets the lifetime of the Anthropic access token minted when an incoming JWT matches that rule. In everyday units, the setting spans one minute to 24 hours, and the default is one hour.